**Q: Is there anything built into the Claude Enterprise MCP tunnel stack that proves our traffic goes out through the company's HTTP forward proxy?**

Yes. The tunnel client has a `doctor` command that reports how the client connects to Anthropic, and it is the check to use for this. On Docker Compose, run it in the deployment directory:

```bash
docker compose exec tunnel-client /tunnel-client doctor --config /etc/tunnel-client/config.yaml
```

On Helm, you run it inside each gateway pod with `kubectl exec` and a different config path. The result is a pass when both `relay.anthropic.com` hostnames show a `path` line naming your forward proxy and an `auth` line beginning with `OK`. The forward proxy here is your network's proxy, which is separate from the stack's own `mcp-proxy`.